**Q: Isn't an Opus model only for heavy reasoning work? It feels like an odd default for a customer support chatbot.**

Claude Opus 5.6 is in fact the recommended starting point for customer support. Picking a Claude model for this job depends on trade-offs among cost, accuracy and response time, and Claude Opus 5.6 balances all three. It also suits even the most complex support scenarios, those that require deep reasoning across long, multistep conversations.

Should response time become the problem, lower the effort level for faster replies. If retrieval-augmented generation (RAG), tool use or long prompts still leave replies too slow, try Claude Haiku 5.5, which is fastest at `low` effort.